**Which installs can't I just "print and write down" when recording CA fingerprints before removing part of a Claude Enterprise MCP tunnel?**

A few cases need more than the printed value of the certificate authority (CA) fingerprint:

- **An added Docker Compose host** uses its first host's CA, so record each fingerprint of the first host whose certificate it uses.
- **An install partway through a CA replacement** gets the old CA's fingerprint from your records, plus any new one that the command prints.
- **A CA that is still served after a return to the old CA** goes in the record too.
- **A CA served by an install that prints nothing** must also be recorded.

A missed fingerprint may get revoked later, and requests then fail immediately on any install still using that CA.